**Q: Is there a separate rate card in CCUs for each model? I can't find one for Claude Platform on AWS or Claude in Microsoft Foundry.**

You don't need one, because the rating happens in dollars. On both platforms, Anthropic follows three steps in order:

1. Token usage is rated in USD at the standard per-model, per-feature rates, the same ones shown in Anthropic's model pricing table.
2. Any negotiated discount is applied to that dollar amount.
3. The result is converted to Claude Consumption Units (CCUs) at $0.01 USD per CCU.

To estimate, price your workload from the model pricing table, take off your discount if you have one, and divide by $0.01. Usage that comes to $35 after discounts is 3,500 CCUs.